`styles/themes.js` is the file that holds theme colors and styles in the Claude Customer Support Agent quickstart from the anthropics/claude-quickstarts repository. It exports an object named `themes`. A theme in that object, such as `neutral`, carries one color set under `light` and another under `dark`.

```javascript
// styles/themes.js
export const themes = {
  neutral: {
    light: {
      // Light mode colors for neutral theme
    },
    dark: {
      // Dark mode colors for neutral theme
    }
  },
  // Add more themes here
};
```

Adjusting the color values in this file modifies an existing theme, and new themes can be added alongside it.